**The `client.files` namespace after beta**

In the Anthropic Ruby SDK, the `client.files` namespace holds the calls for the Claude Files API, which lets a program upload a file and then refer to it by ID in a message. The Files API is out of beta, so these calls go out with no beta header. That holds only for SDK 1.64.0 or later. Code written earlier against the `files-api-2025-04-14` beta header can be migrated off that header and onto `client.files`.

```ruby
require "pathname"

file = client.files.upload(
  file: Anthropic::FilePart.new(Pathname("report.pdf"), content_type: "application/pdf")
)
```